# How to show HTML mockups beside Claude's questions (TypeScript Claude Agent SDK)

This procedure is for a TypeScript app that displays Claude's clarifying questions, which arrive as `AskUserQuestion` tool calls, and wants a visual sample next to each choice.

**1. Turn on HTML previews.** Nest `previewFormat: "html"` under `toolConfig.askUserQuestion` in the query options, next to the `canUseTool` callback that receives the questions.

```typescript
import { query } from "@anthropic-ai/claude-agent-sdk";

for await (const message of query({
  prompt: "Help me choose a card layout",
  options: {
    toolConfig: {
      askUserQuestion: { previewFormat: "html" }
    },
    canUseTool: async (toolName, input) => {
      if (toolName === "AskUserQuestion") {
        return showQuestions(input); // your own handler
      }
      return promptForApproval(toolName, input); // your own handler
    }
  }
})) {
  console.log(message);
}
```

**2. Read each preview.** The value at `input.questions[].options[].preview` is either an HTML string or `undefined`. When present, it is a `<div>` fragment with styling. The SDK has already rejected `<script>`, `<style>`, and `<!DOCTYPE>` by the time your callback is invoked.

**3. Guard the rendering.** Draw the mockup only when `preview` is defined. A color-scheme question is likely to include one, while a yes/no confirmation or a purely textual choice comes without it.

**4. Send back the selection.** Allow the call and supply two fields in `updatedInput`. `questions` is the array you received, returned as is, because tool processing requires it. `answers` maps the text of each `question` to the `label` of the option the user picked.

```typescript
return {
  behavior: "allow",
  updatedInput: {
    questions: input.questions,
    answers: { "Which card layout do you prefer?": "Compact" }
  }
};
```